The output template of the proposal-builder skill, in Anthropic's Small Business plugin, contains a made-up worked example about a proposal for 5 rooftop units. One of its open assumptions is roof access by existing ladder, with USD 1,800 added if a crane is needed. The review tells the owner that this assumption is stated in the proposal itself, "so it's a change order rather than an argument."